**In-memory or durable storage for MCP webhook subscriptions**

An MCP server author choosing between in-memory state and durable storage for webhook subscriptions is also choosing how long the grants should be. A server that wants soft state, cleaned up when clients stop refreshing, hands out short lifetimes. One that hands out long lifetimes takes on keeping the subscription for that long, with durability to match. SEP-3415, the MCP Events Extension proposal created 2026-10-05, calls the TTL the server's resource-control knob for this reason, and the server sets it with `refreshBefore` when answering `events/subscribe`.